If your desktop environment never implements zooming into a region, the tokens that describe that action can be dropped. About 410 of the roughly 4,500 input tokens of definition overhead go away when the member is disabled. The token counting endpoint offers an estimate ahead of sending, and `usage` in the response reports the precise number afterward. The setting is the `zoom` member of Claude's computer use toolset, `computer_toolset_20260801`, which is on by default and is disabled by adding this to the `tools` entry:

```json
"configs": {"zoom": {"enabled": false}}
```